**Should I alert on zero-length thinking chunks from the Claude API?**

*Our monitoring flags any streamed delta with an empty payload as a possible fault, and thinking blocks keep tripping it.*

Exempt them. A `thinking_delta` whose `thinking` string is empty is ordinary in a Messages API stream. When the thinking display setting is `"omitted"` or `"updates"` (beta), a thinking block that holds reasoning streams at least one empty delta and then its signature in a `signature_delta`. Since `"omitted"` is the default on Claude 4.7 and later models and Claude Mythos Preview, you will see this routinely there. A block that does have text can also begin with empty deltas, so an empty first chunk says nothing about what follows. Keep reading the block's events as usual.